A Linux administrator at a research lab edited the `policyHelper` entry in the lab's Claude Code policy file. Other edits to that file had shown up in open sessions on their own, but this one seemed to do nothing.

`policyHelper` is one of the delivery control keys in Claude Code managed settings, and a new or changed entry takes effect at the next launch, so running sessions don't pick it up. He should have developers relaunch Claude Code.

A second case can explain a helper that stays idle after a relaunch. Server-managed settings, the policy Claude Code fetches from the claude.ai admin console or a gateway, may shadow the helper at that launch. If so, the helper runs as soon as a fetch reports that those settings were removed, without waiting for a further launch.